**Suppose Claude calls `code_execution` and my own `get_order` tool in parallel. Does Anthropic run the code first and then ask me for the order?**

The order is the reverse. When one group of parallel tool calls mixes a server tool with a client tool, the Claude API hands control back to you before the server tool runs. The response has `stop_reason: "tool_use"`, a `tool_use` block for `get_order`, and a `server_tool_use` block for `code_execution` that has no result block yet.

Run `get_order` and send its output back as a `tool_result` block in your next request. After you return the client tool results, the API runs the pending server tool. Don't supply a result for `code_execution` yourself; Anthropic executes it.